For a deal team reviewing a private equity target's customer economics, the results arrive in three forms. Red flags and areas needing further diligence are listed, key metrics and benchmarks are condensed onto one summary slide, and an Excel workbook holds the unit economics dashboard, cohort matrix and ARR (annual recurring revenue) bridge. This package is the output specified in Step 5 of `unit-economics`, a skill in the private-equity plugin of Anthropic's anthropics/financial-services GitHub repository.